An archivist at a local history museum, Ingrid, has a Python chatbot that searches a catalogue through a Model Context Protocol (MCP) server. Short answers reach Claude, but when the tool attaches a whole transcript as a document, her conversion code ignores it.

The `tool_result_content` function in the Python "Build an MCP client" tutorial (MCP Python SDK 2.4.0 or higher) covers both shapes of text when preparing a result for the Messages API. A `TextContent` block becomes a text block with `block.text`. An `EmbeddedResource`, a resource carried inside the tool result, becomes a text block holding `block.resource.text`, provided its `resource` is a `TextResourceContents`.

```python
for block in result.content:
    if isinstance(block, TextContent):
        content.append({"type": "text", "text": block.text})
    elif isinstance(block, EmbeddedResource) and isinstance(block.resource, TextResourceContents):
        content.append({"type": "text", "text": block.resource.text})
```

All three types are imported from `mcp_types`, which is installed along with `mcp`.